A platform administrator at a university lab on Claude Enterprise is setting up a dashboard that shows who has been given each staff-made Plugin. Before writing code, she needs to know which kind of key to hand the dashboard.

The call she needs is List Plugin Shares in the Plugins API, `GET /v1/organizations/plugins/{plugin_id}/shares`. It accepts these credentials:

- An Admin API key with the `read:plugins` scope.
- An Admin API key with the `read:org_audit` scope.
- A Compliance Access Key with the `read:compliance_org_data` scope.

The last option has a condition: `read:compliance_org_data` is accepted only while the Compliance API is enabled. If her organization does not have the Compliance API enabled, she should use an Admin API key with one of the first two scopes. The key goes in the header `Authorization: Bearer $ANTHROPIC_API_KEY`.